Priya finished setting up her study assistant in September. Now it is October, one detail about her coursework has changed, and she wants to fix it without answering every setup question again or opening a YAML file.

The law-student plugin in Anthropic's claude-for-legal GitHub repository has a skill for this, called `customize`. It guides a law student through changing one thing in the study profile, without re-running the cold-start interview (the plugin's first-run setup) and without hand-editing YAML. Priya types:

```
/law-student:customize
```

The command also takes an optional argument, hinted as `[section name, or describe what you want to change]`. She could name a section, or describe the change in her own words:

```
/law-student:customize bar prep
```